A nonprofit's grants officer opens a donations export with dozens of columns and cannot tell which ones to add up and which to group by. The `/explore-data` skill in the data plugin of Anthropic's knowledge-work-plugins repository has Claude sort every column into one of seven types. An Identifier is a unique key, foreign key or entity ID. A Dimension is a categorical attribute for grouping or filtering, such as status, type, region or category. A Metric is a quantitative value such as revenue, count, duration or score. Temporal columns hold dates and timestamps like `created_at`, `updated_at` or `event_date`. Text columns are free-form fields such as description, notes or name. Boolean columns are true/false flags. Structural columns hold JSON, arrays or nested structures. Her gift amounts fall under Metric, and donor region under Dimension.